A freelance web developer moves between the browser and the command line all day. He dislikes setting up any tool in two places, because he then has to remember which copy is the newer one.

For Claude's skills and plugins, he can skip that chore. The ones he has enabled on his claude.ai account now sync to Claude Code sessions in the terminal, as long as those sessions are signed in with the same account. Anthropic's changelog gives the result in these words: "you don't have to install them twice or keep two copies in step."

In practice he enables a skill or plugin on claude.ai and signs in to Claude Code with that account. No second installation for the terminal is needed, and he has no separate copy to maintain by hand.